`"customEndpoint"` is an entry in Claude Code's managed `allowedProviders` list (v2.1.285 or later) that covers the Anthropic API or a cloud provider's API sent to another host. A session of this kind needs a pin, meaning a value set in a managed `env` block, for the variable that names the host, such as `ANTHROPIC_BASE_URL`. A gateway sign-in's URL needs a pin too, and for that URL the `forceLoginGatewayUrl` value in the machine's own managed settings also counts as the pin.